An on-call engineer added debug messages to the container entrypoint of Anthropic's Long-Horizon Coding Agent Demo, yet none appear in the cloud logs. He had used `print()`.

ONBOARDING.md in the archived repository anthropics/riv2025-long-horizon-coding-agent-demo flags this as critical: `print()` output is not captured by CloudWatch when running in AWS Bedrock AgentCore. Only output from Python's `logging` module reaches CloudWatch, via OTEL (OpenTelemetry) auto-instrumentation. For that reason `bedrock_entrypoint.py` is set up like this:

```python
logging.basicConfig(level=logging.INFO, format='%(asctime)s [%(name)s] %(levelname)s %(message)s')
logger = logging.getLogger("agent.entrypoint")
# Use: logger.info("...") NOT print("...")
```

He replaces each `print()` with `logger.info(...)`, then rebuilds and pushes the Docker image, which is required whenever code changes. The logger name `agent.entrypoint` appears in CloudWatch events, and the guide's monitoring commands use it to filter the relevant entries.